**Logging why a batched request failed, in C#**

The operations log of a car-parts marketplace says only "failed" next to a dozen listings that Claude was meant to tidy up in a bulk run. The on-call developer wants the kind of error printed beside each listing number.

The run used the Message Batches API, which submits many requests as one batch. In the Anthropic C# SDK, a failed request is detected with `item.Result.TryPickErrored(out var failed)`, which returns true for that outcome. The error type is then read with `failed.Error.Error.Type.Raw()`. The doubled `.Error.Error` is correct and is easy to mistake for a typo.

```csharp
await foreach (var item in client.Messages.Batches.ResultsStreaming(batch.ID))
{
    if (item.Result.TryPickErrored(out var failed))
    {
        Console.WriteLine($"{item.CustomID}: {failed.Error.Error.Type.Raw()}");
    }
}
```

`client` is an `AnthropicClient`, and `item.CustomID` is the label set on the request. Canceled and expired requests have their own checks, `TryPickCanceled` and `TryPickExpired`.